When the early rounds of a siege run have not ended the loop, the later rounds change character. The limit on how many queries a wave may hold goes up, all workers launched are of the `math-proof-worker-deep` type, and escalation clauses are included in the plan brief. The round where this begins is round 4 by default, controlled by the ESC_ROUND setting of `/math-proof:siege` in Claude Code's math-proof plugin.